Resumable Messages, a beta feature, changes how a paused turn is continued in Claude's Message Batches API. When a batch request enables it and the result has `stop_reason: "pause_turn"`, meaning the turn did not complete, the continuation goes in a later batch. That request sends the result's resumption token along with the paused content. Resume promptly, because the token can expire soon after the batch ends.